"AI capabilities and limitations" is one of the AI Fluency courses at Claude Academy, Anthropic's free learning site. Its goal is an accurate mental model of what large language models can and cannot do. The course covers five topics: next-token prediction, knowledge, working memory, steerability, and context limits.